# Questions about a streaming agent interface on the Anthropic TypeScript SDK

**How is a tool defined for the beta tool runner?**
With Zod, call `betaZodTool` with a `name`, an `inputSchema`, a `description` and a `run` function:

```ts
import { betaZodTool } from '@anthropic-ai/sdk/helpers/beta/zod';
import { z } from 'zod/v4';

const weatherTool = betaZodTool({
  name: 'get_weather',
  inputSchema: z.object({ location: z.string() }),
  description: 'Get the current weather in a given location',
  run: (input) => `The weather in ${input.location} is foggy and 60°F`,
});
```

Awaiting `anthropic.beta.messages.toolRunner()` with `model`, `max_tokens`, `messages` and `tools: [weatherTool]` produces the final message.

**Can a person approve a risky call when tools run eagerly?**
Yes. With `stream: true` and `runToolsEagerly: true`, tools start as soon as their calls are written, but a call can be held until the loop body ends. On the `content_block_start` event of the `tool_use` block, such as one named `delete_file`, call `runner.deferToolCall(event.content_block)`. The call has not started at that point.

**When should the held calls be read?**
After the stream ends, since `runner.deferredToolCalls` lists them without waiting. Leaving the runner loop with `break` at that point means a held call never runs.

**Why does the same text appear twice in a reply?**
If the client uses the beta `betaAutoResumeMiddleware`, which resumes turns that stop early, a fallback model begins the text again instead of continuing it. Text from before the `fallback` block can then be repeated after it.

**How is the duplicate removed?**
On arrival of the `fallback` block, clear what the reply has displayed since the last tool result. Subscribe to `contentBlock` to see the block, because the `text` event leaves it out. The history sent back to the API stays unchanged.